To connect a managed MCP server in Claude Desktop on 3P for a GCC High or DoD tenant, use the system browser, because brokered sign-in for this feature supports commercial and Microsoft 365 GCC tenants only. Register the loopback redirect URI, and omit both `authFlow` and `tenantId` from the entry's `oauth` object. That object needs `clientId`, `scope`, and an array holding the tenant's `.us` address, in the field called `authorizationServer`:

```json
"authorizationServer": ["https://login.microsoftonline.us/TENANT_ID/v2.0"]
```